**Safari 17+ and mobile limits for Zoom web meetings**

Version 17 is the Safari threshold for two features of an embedded Zoom meeting. Gallery view on Safari needs 17+ with macOS Sonoma, and sending a screen share needs 17+, together with macOS 14+ when the app uses the full-page Client View. On iOS and Android, gallery view is available but sending a screen share is not. Chrome, Firefox and Edge support both features. These limits for the Zoom Meeting SDK for Web are stated by the zoom-meeting-sdk-web skill in the partner-built Zoom plugin.